SEP-3398, accepted on 2026-10-14, was motivated by two gaps in Model Context Protocol (MCP) process. The guidelines for SEPs, the MCP proposals, defined sponsorship, review, acceptance and finalization without connecting those stages to a recurring release calendar. The SDK tiering policy expected Tier 1 support before a specification release, with timelines agreed per release. The proposal adds explicit milestones so that contributors know when priorities are set, when proposals can receive a decision and when implementations must be ready.